A recurring calendar reminder is the recommended way to run the weekly commands in Anthropic's plugin for in-house litigation counsel, since it ships with no automatic scheduling. Its Gmail and scheduled-tasks integrations depend on MCP (Model Context Protocol) servers that users configure in their own environment; neither comes bundled. Both are additive, and when they are absent the outputs go to files to be sent by hand. The plugin that works this way, end-to-end with or without them, is `litigation-legal` in anthropics/claude-for-legal.